A cross-file type conflict reached the compile step of a Python to TypeScript port because no reviewers had looked at the files first. With tsc this cost seconds, but in a cargo-class target it would be expensive. Budget scaling had cut the process down to implementer, in-loop tsc and parity, a deviation that production runs are told not to repeat. The run notes of the Claude Code Migration Kit treat this Run 1 outcome as the run's best evidence for the omitted stage, the Step 3 pass with two adversarial reviewers per file.